Two teams in one company can end up needing the same feature for different reasons. One team sends user profile IDs when it uses Claude Models on Google Cloud (Google managed) or Amazon Bedrock. The other begins using Claude in a new account, project, or subscription where the organization's existing Anthropic programs should also apply. Both situations call for a linked cloud account, Anthropic's term for a cloud account that the organization has proved it administers.